**Per-customer cost attribution with fallbacks turned on**

*We bill our customers for API usage. I've always treated one Messages API response as one model at one rate. Does that survive server-side fallback?*

It doesn't. Under server-side fallback (beta), billing happens attempt by attempt, and each attempt is charged at the prices of the model that ran it. If Claude Opus 5.5 declines and a different model answers, the first attempt is priced at Claude Opus 5.5's rates and the second at the fallback model's rates. The response breaks the attempts out in `usage.iterations`: an entry of type `message` for the requested model and an entry of type `fallback_message` for the fallback model, each naming its `model` and giving its own token counts. Work from those entries rather than from a single rate for the whole response.